Count the parts of Claude Managed Agents that sit on your infrastructure and you have the name of your hosting option. Zero parts, with Anthropic running the tool sandboxes, the service, and the model, is cloud sandboxes, the default. One part, the sandboxes, with the service and model still at Anthropic, is self-hosted sandboxes. Two parts, the sandboxes plus the service that holds the API, agent loop, and storage, is self-hosted Managed Agents.